Variations & Personalization for Etsy is a plugin listed in the Claude marketplace that sets up two kinds of buyer choice on an Etsy listing. The first kind is variations, meaning sizes, colours and styles, each combination of which gets a price and a stock count. The second kind is personalization, meaning fields that buyers fill in: text, a dropdown or a photo upload. According to its listing, the plugin lets the seller see the full grid before anything goes to the Etsy listing.